A genealogy site is adding a feature that turns census notes into short family narratives. Its developer hears that Claude Platform has two kinds of secret and isn't sure which one the feature's server needs, or whether it needs one at all.

The two kinds have different jobs. A Developer API key calls Claude: it is a secret created in the Claude Console and sent with each request. An Admin API key manages an organization. Writing narratives means calling Claude, so the Developer API key is the relevant kind.

A key isn't always necessary, because Claude Platform also has authentication methods that don't use one. Keys suit two cases: tools that need a key, and servers where no identity provider is available. If the genealogy server has no identity provider, a Developer API key is a fitting choice.